**Messaging between Claude Code sessions on Windows**

Windows users of Claude Code gained cross-session messaging on August 21, 2026, with version 2.1.239, matching what macOS and Linux already had. Before that version, a reachable teammate could look absent because listings showed only subagents and other sessions; the release added live teammates to the results of `/list-agents` and `ListAgents`. A session could also now learn the name its peers use to reach it, which `ListAgents` reports. Sessions across your machines discover one another through `ListAgents` and exchange messages through `SendMessage`.